Drawing a data-flow diagram for a solar installer's job-tracking assistant, a developer gets stuck on one arrow. Claude asks questions of the private MCP (Model Context Protocol) server, so the arrow should point in. Yet the link is described as dialing out.

Both arrows are correct, and MCP tunnels on Claude Platform (research preview, available on request) need both on the diagram. The connection arrow starts at cloudflared, the connector container in the installer's network, and points outward to the tunnel edge (Cloudflare's edge servers) on port 7844. That connection stays open. The request arrow points the other way: MCP requests leave Anthropic, ride the open connection to cloudflared, pass to the proxy (Anthropic's routing container) and reach the job-tracking server.

The label "outbound-only" belongs on the connection arrow alone. It says nothing about the requests, which travel inward.